Incident investigation, compliance demonstration and behavioral analysis all rest on knowing what an agent did, when, and under what authority. The minimum that Anthropic's Zero Trust guide for AI agents asks for is a timestamped record of every tool invocation, every data access and every external communication, noting which agent acted, what the action was and the request context, kept for as long as regulations require. This baseline is the Foundation tier of action logging.